Automatic file offloading of tool output in Claude Managed Agents (beta) begins when an output exceeds 100,000 characters, which is about 25,000 tokens. The output is written to a file in the sandbox without any action from the developer. In place of the whole result, the model is given a truncated preview together with the file path, and it can read the full content from that file.